The `deletion_protection` setting of Anthropic's Terraform provider starts out enabled on the resource types that have it, and some types lack it. While it is on, any attempt to destroy the resource fails, and so does any attempt to replace it. Protection has to be turned off first, in a separate apply. Review the plan and get the resource owner's agreement before turning it off. The provider is in beta.